**The thin Python dispatcher in handoff migrations**

A thin Python dispatcher is a small piece of application code that picks which agent handles a request, rather than letting the language model decide the routing. It is worth considering when moving an OpenAI Agents SDK app with handoffs to the Claude Agent SDK and the app relies on "agent B takes over and agent A never runs again". A Claude Agent SDK orchestrator stays in control once it has delegated to a subagent, so it does not reproduce that behavior. For pure routers, where triage passes to a specialist, the two designs differ little.